**Why does the Console want an email address when I add a spend limit?**

*Total beginner. I found the spending settings for Claude Models on Google Cloud (Anthropic managed) and got prompted for a recipient. Can I skip it?*

You can't skip it. Every limit requires at least one recipient for spend limit emails, and the Claude Console prompts you when none has been added yet. Enter an address that someone reads, then finish setting the limit.

The place for all this is the Spend limits page, at `platform.claude.com/spending/spend-limits`. It displays the monthly spend cap for your usage tier, and it's where you set limits of your own that are lower than that cap.